**`ANTHROPIC_API_KEY` is exported with my gateway key, but Claude Code ignores it. No error, no prompt. Why?**

Most likely the key was declined at some point. Exporting the variable isn't enough in an interactive Claude Code session, because the key requires a one-time approval from you. Once a key has been turned down, Claude Code skips it from then on and doesn't ask a second time, which explains the silence.

Open `/config` and turn on the `Use custom API key` option to start using it. You can confirm the situation beforehand with `/status`: an `Unused API key` line on the **Status** tab means the session isn't using the key in `ANTHROPIC_API_KEY`.